Self-hosted Claude Managed Agents is available by request. A developer who wants it contacts their Anthropic account team to ask for access. There is a second path for people whose Claude Console organization has already been granted access: they sign in to the Claude Console at https://platform.claude.com and switch to that organization.